A change reviewer at a logistics firm is asked to approve a recovery plan that deletes objects and Helm history on a production GKE cluster. She worries about losing users' work, and the author has also tidied the settings file in the same change.

The plan is the recovery reinstall of the `cma-sandboxes` Helm chart for Claude Managed Agents self-hosted sandboxes, used when GKE removed the `v1alpha1` Agent Sandbox API before the release moved to `v1beta1`. It deletes the two objects Helm cannot update, the SandboxTemplate and the SandboxWarmPool, plus Helm's history of the release, then installs over what remains. No sandbox, volume or network policy is deleted.

The tidying needs care. `gke.sandboxAPIVersion` must come out of the settings file, but every other `egress` and `gke` setting must stay as the release has it, because this install removes no policy that different settings would drop.